**Same MCP server is in my local Claude Code config and also set up as a claude.ai connector. Do I get it twice? Which one counts?**

Claude Code 2.1.84, released March 26, 2026, began deduplicating MCP (Model Context Protocol) servers that are configured both locally and via claude.ai connectors. With that change, the server was no longer duplicated, and the local config won.

When the two definitions differ, the local configuration is therefore the one to inspect, since it took precedence over the claude.ai connector under the 2.1.84 rule. If the server still appears to be duplicated, run `claude --version` and check whether your install is older than 2.1.84.